# Reading the logs of an MCP tunnel stack

An MCP tunnel on Claude Platform (research preview) includes two components whose logs you read when something breaks. cloudflared holds the outbound connection to the tunnel edge. The proxy receives Anthropic's inner TLS and forwards requests to your upstream MCP servers. Five messages have known causes, and they sort by whether the component exits or keeps running.

## The proxy exits

`cannot unmarshal !!seq into map[string]string` is a YAML shape error. The `routes` value was written as a list, and the proxy expects a map of names to URLs: `routes: { name: http://host:port }`.

`open /data/tls.key: permission denied` is a file mode problem. The proxy container does not run as root, so a key with mode `0600` is unreadable to it. Run `chmod 644 data/tls.key`.

## The proxy logs an error about a request

`no route for host` has two possible causes: `tunnel_domain` differs from the domain assigned to the tunnel, or someone changed `config.yaml` and never restarted. Copy the domain exactly from the tunnel detail page into `tunnel_domain`, then run `docker compose restart mcp-proxy`.

`IP validation failed: <ip> is not a private address` means the upstream MCP server's hostname resolved outside the RFC1918 ranges (`10.0.0.0/8`, `172.16.0.0/12`, `192.168.0.0/16`). By default those are the only addresses the proxy dials, as protection against SSRF.

## cloudflared logs an error

`No ingress rules were defined`, paired with HTTP 500 at the caller, says that cloudflared has no local target to pass traffic to. The cloudflared service needs both `--url http://localhost:8080` and `network_mode: "service:mcp-proxy"`.